**`context.route` in a TypeScript browser toolset driver**

`context.route` is the Playwright call that installs a request hook on a browser context. Inside a driver class for the beta browser toolset of Anthropic's TypeScript SDK, register it with `"**/*"` and a callback that runs `route.continue()` for allowed URLs and `route.abort("blockedbyclient")` for the rest. The check is `isAllowed`, the function the URL policy also uses, shown here as an example that is not production grade.

```typescript
const ALLOWED_HOSTS = ["example.com", "iana.org"];
const SCHEME_PREFIX = /^[a-z][a-z0-9+.-]*:/i;

function isAllowed(url: string): boolean {
  if (url.toLowerCase() === "about:blank") {
    return true;
  }
  const withScheme = SCHEME_PREFIX.test(url) ? url : `https://${url}`;
  const parsed = URL.parse(withScheme.replaceAll("\\", "/"));
  const host = parsed?.hostname ?? "";
  const listed = ALLOWED_HOSTS.some((name) => host === name || host.endsWith(`.${name}`));
  return (parsed?.protocol === "http:" || parsed?.protocol === "https:") && listed;
}

// In the driver class, on a Playwright browser context.
await context.route("**/*", (route) =>
  isAllowed(route.request().url()) ? route.continue() : route.abort("blockedbyclient")
);
```